**intent.md files: separate repo or not?**

Usually not. For a single product, Anthropic's AI-native SDLC playbook names an `intent/` folder inside the product repo as the simplest home for intent.md files, the Markdown proto-specs that begin development work. Storing them there keeps the chain of artifacts beside the code that is derived from it.

A dedicated intent repo adds overhead, and it is worth that cost only when intent spans many repositories. If you work in a monorepo, the intent home is a directory. In every layout, the home should be shared, version controlled, and watched by the product owner.